Skill identity, under SEP-2640 (the MCP Skills Extension, created 2026-04-23), does not depend on the URI scheme. A host MUST NOT conclude that a resource is a skill merely because of its scheme, and `skill://` is no exception. There are two ways to learn it. One is an entry from `skills/list`, the authoritative record of the skills a server publishes. The other is an explicit reference from the server's `instructions` field, another skill or the user, confirmed by `skills/get`, the method that returns one skill's entry by URI. The server answers for a skill it serves and errors otherwise.